**Blocking tools, setting a permission mode and auto-loading skills for Claude Code agents**

Three needs in configuring Claude Code custom agents were met by fields from two releases. Keeping specific tools away from an agent became explicit on October 30, 2025, when 2.0.30 added `disallowedTools` to agent definitions. Giving a custom agent a permission mode came on November 18, 2025 with the `permissionMode` field in 2.0.43. Having skills load automatically for a subagent was also covered by 2.0.43, through a frontmatter field for skills.